**`SYSTEM_PROMPT` in the 00-warmup breakout**

`SYSTEM_PROMPT` holds the system prompt of the company-briefing agent in the `00-warmup` breakout of Anthropic's agent-sdk-workshop repository, and you are free to rewrite it. Doing so is the fourth suggested experiment, after running the starting config, removing `"memory"` from `TOOL_CATEGORIES` and emptying `SUBAGENTS`. This differs from the workshop's guided demo, where the system prompt was locked inside the Python file `agent.py`.